**How a repository enters a Claude Tag session**

Claude Tag lets Claude take code requests in Slack channels under its own GitHub identity, the Claude GitHub App. A bundle is a set of access grants, including repositories, that applies to chosen workspaces and channels. Access to a repository and the presence of its code are separate things. Putting a repository in a bundle makes it available in every channel where the bundle applies, but it copies nothing into a session. Each session begins with no repositories checked out. Claude clones one when the request names it, or when someone in the thread says which repository to add. For this reason, teams should put the repository name in the first message of any code task.

Once the clone completes, the repository's Claude Code configuration arrives on the next turn, and nobody has to ask for it. Two kinds of content load:

- Project context from `CLAUDE.md`, `.claude/CLAUDE.md`, and `.claude/rules/*.md`
- Skills stored in `.claude/skills/`, which Claude can then use in the session

Two parts of a Claude Code setup stay inactive. Hooks defined in the repository's `.claude/settings.json` don't run in the session, and the repository's `.mcp.json` is never loaded. A project that depends on either file can't count on it in Claude Tag.

Repository skills have a narrow reach: they exist only in sessions that have that repository. A skill kept in one service's `.claude/skills/` folder is absent from a thread that never adds that service's repository. When every channel under a scope needs the skill, add it through a skills repository instead.